To keep a record of what happened in a matter, the Litigation Counsel Plugin (`litigation-legal` in Anthropic's claude-for-legal GitHub repository) uses a per-matter log whose earlier entries are left as written and which, in practice, only gains new ones. Its first content comes from `/matter-intake`. Further entries arrive through `/matter-update` and `/matter-close`. That log is the file `history.md` in the matter's folder.